**Which Get Deployment request fits your platform?**

Retrieving a deployment (a configured instance of an agent in the Claude Managed Agents beta) looks different on each of three platforms. The host and authentication change, while all three requests send `anthropic-version: 2026-10-21` and `anthropic-beta: managed-agents-2026-04-01`. The endpoint treats those two headers as optional, along with `anthropic-workspace-id`. The version and workspace headers are strings, and `anthropic-beta` is an array of AnthropicBeta values.

**If you call the Claude API directly,** authenticate with your API key as a bearer token:

```bash
curl https://api.anthropic.com/v1/deployments/$DEPLOYMENT_ID \
    -H 'anthropic-version: 2026-10-21' \
    -H 'anthropic-beta: managed-agents-2026-04-01' \
    -H "Authorization: Bearer $ANTHROPIC_API_KEY"
```

**If you use Claude Platform on AWS,** sign the request with SigV4 using AWS credentials. The region appears in the hostname, and the workspace ID goes in a header:

```bash
curl https://aws-external-anthropic.$AWS_REGION.api.aws/v1/deployments/$DEPLOYMENT_ID \
    -H 'anthropic-version: 2026-10-21' \
    -H 'anthropic-beta: managed-agents-2026-04-01' \
    --aws-sigv4 "aws:amz:$AWS_REGION:aws-external-anthropic" \
    --user "$AWS_ACCESS_KEY_ID:$AWS_SECRET_ACCESS_KEY" \
    -H "x-amz-security-token: $AWS_SESSION_TOKEN" \
    -H "anthropic-workspace-id: $ANTHROPIC_AWS_WORKSPACE_ID"
```

**If you use Google Cloud (Anthropic managed),** the bearer token comes from gcloud, and both the project and the workspace ID are part of the URL path:

```bash
curl https://claude.googleapis.com/v1/projects/$ANTHROPIC_GOOGLE_CLOUD_PROJECT/locations/global/workspaces/$ANTHROPIC_GOOGLE_CLOUD_WORKSPACE_ID/invoke/v1/deployments/$DEPLOYMENT_ID \
    -H 'anthropic-version: 2026-10-21' \
    -H 'anthropic-beta: managed-agents-2026-04-01' \
    -H "Authorization: Bearer $(gcloud auth application-default print-access-token)"
```

Every one of these URLs ends in `/v1/deployments/$DEPLOYMENT_ID`. The workspace is the detail that moves: the direct Claude API command above leaves it out, the AWS command carries it in `anthropic-workspace-id`, and the Google Cloud command places it after `/workspaces/`.